The founders of a game-writing tool received word that Anthropic approved their company to offer Enterprise Frontier Safeguards (EFS), the beta under which customers use supported Claude models while safety data sits in a bucket that the company or the customer holds. An engineer plans to begin configuration tomorrow. Studio writers use the tool to type any instruction about characters or quests and get free-form prose back.

That makes the offering promptable, meaning end users send open-ended prompts and receive open-ended output. Approval to offer EFS doesn't automatically cover this case: not every approved company can offer EFS for a promptable offering. If nobody at the company is sure that theirs can, the engineer should pause and ask Anthropic before starting the setup. The question goes to the company's Anthropic account team, or to the Anthropic sales team if it has no account team.